A DevOps contractor was asked to replace an expiring password that Claude Code sessions send to a staging server. She spots an edit event for that secret in the audit history and assumes a colleague already did the job.

An edit event cannot mean that. An update to a Claude Code agent proxy credential, recorded in the Compliance API feed (`GET /v1/compliance/activities`) as `ccr_agent_proxy_credential_updated`, can change only two settings: the display name and the allowed host patterns. The secret material can be replaced only through a rotation, which appears as `ccr_agent_proxy_credential_rotated`. To confirm the password was replaced, she looks for a rotation whose `previous_credential_id` matches the credential in question:

```
GET /v1/compliance/activities?activity_types[]=ccr_agent_proxy_credential_rotated
```

If no such event exists, the update she saw touched only the name or the hosts.